`binary:` in the migration log tells you whether you're reading the right log in a Kubernetes rollback of self-hosted Claude Managed Agents. The old release's number should follow it. If the new release's number is there, run the command again (`$server` is the server Deployment's name):

```bash
kubectl -n cma-server logs job/$server-migrate
```

Read it while Helm waits, because the log of a failed migration disappears. An operator who misses it repeats the `helm upgrade` of the server chart.